Updating Claude's instructions in the middle of a conversation needs care on Claude Opus 5.6. Rewriting the `system` prompt alters content that precedes returned thinking blocks, and by default that fails the API's prefix check with a 400 error. An addition at the end of the history avoids the failure and preserves prompt cache hits: on supported platforms, append a message with `role: "system"`. An app still running Claude Sonnet 5 or Claude Opus 4.1, 4.5, 4.6 or 4.7 has to wait until it switches, since those models lack support for such messages.